# Storage guide: should a transcript store delete thinking blocks the current model cannot read?

Keep them. An application on the Claude API that saves conversations, including each signed `thinking` block, and sends turns to different models gains nothing by pruning blocks per model.

**Unreadable blocks are not billed.** Suppose a stored conversation holds Claude Fable 5.1's thinking and the next turn goes to Claude Opus 5 or Claude Fable 5. Neither older model can read those blocks, so the API excludes them from that single call and charges nothing for the excluded tokens. The `messages` array is never edited. As of 2026-09-03, neither `prefix_mismatch_behavior` mode (`"error"` or `"drop_block"`) turns this into a 400.

**They become useful again.** When the conversation returns to Claude Fable 5.1 with its history intact, that model reads its blocks from before the detour, the older model's block, and the blocks it produced after returning. This was observed through four turns. The identical history, sent to the older model, loses only the Claude Fable 5.1 blocks for that request, and the older model's own block is retained.

**Readable blocks do cost tokens.** Moving up to Claude Fable 5.1 from Claude Opus 5, Claude Fable 5 or another earlier model that it reads requires no work in the client. The stored blocks are fed to the model and are counted in input tokens.

**Drops can be logged instead of predicted.** With the preserved-thinking beta header on, each excluded block is reported like this:

```
{"type": "thinking_dropped", "reason": "model_binding_mismatch", "path": ...}
```

The report appears only with that header. Expect no diagnosis header alongside it, because that header belongs to the prefix check (the test for edited history), and this drop comes from the model check.